**Worked example: what happens when a share starts**

Suppose a remote user begins a camera share in a Zoom Video SDK session on Windows, and the app uses the `ScreenShareManager` C++ example from the partner-built Zoom plugin in Anthropic's knowledge-work-plugins repository.

Before any subscription, the class works out whether the sharer (`pUser`) is the local user:

```cpp
IZoomVideoSDKSession* session = sdk_->getSessionInfo();
IZoomVideoSDKUser* myself = session ? session->getMyself() : nullptr;
bool isMyShare = (pUser == myself);
```

Had `isMyShare` been true, the Start handler would return without subscribing, because the app itself is sending that share. Here the sharer is remote, so the handler asks the share action, the `IZoomVideoSDKShareAction*` that represents this stream, for its canvas with `action->getShareCanvas()`. A null canvas ends the handler.

Next comes the aspect, followed by the subscription:

```cpp
ZoomVideoSDKVideoAspect aspect = ZoomVideoSDKVideoAspect_Original;
if (type == ZoomVideoSDKShareType_Camera) {
    aspect = ZoomVideoSDKVideoAspect_PanAndScan;
}

ZoomVideoSDKErrors ret = shareCanvas->subscribeWithView(
    mainShareWindow_,
    aspect
);

if (ret == ZoomVideoSDKErrors_Success) {
    ShareSubscription sub = {action, user, type, true};
    activeSubscriptions_.push_back(sub);
}
```

Since the type is `ZoomVideoSDKShareType_Camera`, the default `ZoomVideoSDKVideoAspect_Original` is replaced by `ZoomVideoSDKVideoAspect_PanAndScan`. The example's reasoning is that a camera share might benefit from pan-and-scan.

A successful call produces a `ShareSubscription` record with four fields: the share action, the `IZoomVideoSDKUser*`, the `ZoomVideoSDKShareType` and `isSubscribed`, set to true. The record goes into the `std::vector` named `activeSubscriptions_`, where later events find it, or remove it using `std::remove_if` and `erase`, by comparing share action pointers. Any other return value leaves the share unrecorded.